**Why a run can end above its token target**

A museum's cataloguing agent on Claude Opus 5.6 was given 64,000 tokens for a batch of records and finished somewhat over. The developer files a bug, assuming the figure should have stopped it.

This is expected. The figure was set as a task budget (`output_config.task_budget`, in beta on the Claude Messages API with the `task-budgets-2026-03-13` header), which is a soft hint. Claude Opus 5.6 paces itself against a countdown, but it might occasionally go past the budget when interrupting its current action would be more disruptive than completing it. The API does not stop it there.

The limit that the API enforces on output tokens is `max_tokens`. Reaching it truncates the response, which then carries `stop_reason: "max_tokens"`. Code that needs to detect an enforced cutoff should check for that stop reason.